**OK, my server got the ID token back from `auth.claude.com`. Is the connector connected now, or is there more to do?**

There is more. In sign-in with Claude, the ID token tells your authorization server who the person is, but Claude's original authorization request is still waiting. Your server finishes in this order:

1. Use the ID token to find the person's account, or create one.
2. Show your permission screen, where the person allows Claude to access their account with you.
3. After they allow access, complete Claude's request as usual by returning your own authorization code to Claude.

The person then returns to Claude with your MCP connector connected. The feature is in beta, for remote connectors with a Verified directory listing.